Edited OAuth documents take effect once Claude reads them. For an MCP server behind a Claude Enterprise MCP tunnel whose connector has **Tunnel OAuth configuration** off, allow 5 minutes; Claude then rereads the metadata at the next sign-in. A connector with that setting on has to be removed by an Owner and added back with it off, and members must reconnect. A server with no connector needs an Owner to add one, also with the setting off. This step completes the split metadata method.